**Q: My company uses Claude Models on Google Cloud (Anthropic managed). Should I follow the Claude Managed Agents quickstart's account and login steps as written?**

Not as written. The quickstart's examples are built for the Claude API, and that includes its preparation steps of creating a Claude Console account and authenticating with the `ant` CLI or an API key. On Claude Models on Google Cloud (Anthropic managed), use that platform's own setup steps instead, read its guidance on making requests, and adapt the quickstart examples to match. The same advice applies to Claude Platform on AWS, which has its own setup steps and request guidance. Managed Agents is supported in beta on both platforms.